**Q: A design system is just a set of reusable components, right? Is that how the design-system skill in Anthropic's Design plugin treats it?**

No, components are only one of three parts in that skill's breakdown. The design-system skill, in the Design plugin of Anthropic's knowledge-work-plugins repository, starts with design tokens, which it defines as atomic values that define the visual language, such as colors and spacing. Components come second, and these are the reusable UI elements you have in mind. Patterns are the third part: common UI solutions that combine components, such as forms or navigation. In the skill's terms, then, a design system consists of tokens, components and patterns.